Halfway through a batch of translated files, a reviewing agent on Tomasz's game-engine port finds that one of the written translation rules is wrong. Tomasz asks himself whether the agent should simply correct the rule on the spot.

Under the Claude Code Migration Kit's `templates/RULEBOOK.md`, it should not. The Translation Rulebook, the shared document of decisions that every implementer, reviewer and fixer reads before touching code, is read-only inside any loop. An agent that wants a change does not edit the file. The amendment is queued for the human, and it is applied between batches. So the reviewer's proposed correction waits in the queue, the current batch finishes against an unchanged rulebook, and Tomasz applies the amendment before the next batch starts.